Account managers at a stock-photo captioning service keep learning from the agencies themselves that Anthropic has limited them. They ask the backend developer for a heads-up when a limit starts or lifts.

Each agency has a Claude Platform user profile, and a restriction or ban on it is an enforcement action. Anthropic sends no webhook events when an action opens or ends, so the developer needs a scheduled job. At regular intervals, list user profiles with `enforcement_status[]=restricted` and `enforcement_status[]=banned`, paging until `next_page` is `null`. Compare each profile's `enforcement_status` and `enforcement_actions` with the values saved from the previous run, and notify on differences.

A profile that vanishes from this list has two possible explanations: it shows no open action, or it was deleted. The alert wording should allow for both. On Claude Platform on AWS, the enforcement fields don't always report actions.